**Q: My agent uses the SDK helper for Claude API message threads. How do I stream a turn? Our services are in several languages.**

Each SDK's helper has a streaming method. Message threads are a beta feature (header `message-threads-2026-08-12`, which the helper adds for you) that keeps a conversation on the server so later requests carry only the new messages. The streaming calls are:

- Python, TypeScript and Ruby: `thread.stream(...)`
- C#: `thread.SendStreaming(...)`
- Go: `thread.SendStreaming(ctx, params)`
- Java: `thread.sendStreaming(...)`
- PHP: `$thread->sendStream(...)`

C# has one timing detail to know. The request goes out when you start to read the stream, so calling `SendStreaming` and never iterating over the result sends nothing to the API.